**Synchronous versus polled downloads from Google Drive**

When a download from the Google Drive API v3 should be synchronous, the google-drive-api skill's reference in claude-tag-plugins prefers these two calls:

```
GET /files/{fileId}?alt=media
GET /files/{fileId}/export
```

A newer alternative handles blobs and Workspace exports alike. It runs as a long-running operation, handing back an `Operation` to poll, and it takes `mimeType` and `revisionId` as parameters. That alternative is `POST /files/{fileId}/download`.